# How to restrict what Claude's web fetch tool can retrieve

Web fetch lets Claude read webpages and PDFs during a Messages API request. Controls exist for the whole organization and for each request.

1. **Set organization policy.** On the Claude Console's Capabilities page, an admin can disable web fetch, or leave it enabled and set allowed or blocked domains. Once it is disabled, any Messages API request that includes the tool is rejected with a 400 `invalid_request_error` stating that web fetch is not enabled.

2. **Pick one domain list.** Use `allowed_domains`, such as `["example.com", "docs.example.com"]`, to confine fetching to those domains. Use `blocked_domains` to exclude particular ones. The two parameters cannot appear together.

3. **Narrow where URLs come from.** To keep Claude from fetching an address found only in a client-side tool result (output that your application returns), set `url_sources` as shown below.

4. **Cap the count.** `max_uses` limits fetches within a turn, failed attempts included. Nothing is capped unless you set it. With Resumable Messages, a beta feature, a turn resumed by resumption token has the cap applied request by request, and its total can exceed the number you chose.

5. **Limit size and add citations.** `max_content_tokens` sets the maximum content length in tokens, and `citations` enables citations for what was fetched.

```json
{
  "type": "web_fetch_20250910",
  "name": "web_fetch",
  "max_uses": 10,
  "blocked_domains": ["private.example.com"],
  "url_sources": {
    "client_tool_results": { "type": "none" }
  },
  "citations": { "enabled": true },
  "max_content_tokens": 100000
}
```

Every field after `type` and `name` in this definition is optional.